Clients on other machines lose their direct route to the server when a Docker Compose deployment of self-hosted Claude Managed Agents upgrades from 0.14.0 or earlier. The way to serve them is a TLS proxy that runs on the Docker host. The cause is a change in how one port is exposed: in the later releases, port 8400 accepts connections only on `127.0.0.1`.